**Q: One of our engineers got around the marketplace allowlist by launching Claude Code with `--plugin-dir`. How do we close that, and what else gets closed with it?**

Set the `disableSideloadFlags` managed setting; the `strictKnownMarketplaces` allowlist doesn't block `--plugin-dir`. At startup, `disableSideloadFlags` rejects:

- the `--plugin-dir`, `--plugin-url`, and `--agents` flags
- the Agent SDK `plugins` option
- folders named in the `CLAUDE_CODE_PLUGIN_DIRS` variable

It also refuses plugin folders that an Agent SDK application adds mid-session with the `addPlugins` option. `--mcp-config` is rejected as well, with exceptions for configurations made up entirely of in-process `type: "sdk"` servers and for servers named in `allowedMcpConfigFlagServers`. The setting doesn't restrict `.mcp.json` or `claude mcp add`, so pair it with `allowedMcpServers` to govern MCP servers.